**A video-transcoding tool I defined is slow, and my Claude API conversation sits idle until it returns. Any alternative to blocking?**

Async tools are the optional mechanism for a slow user-defined tool. With them, your application answers Claude's call with a `tool_result` block before the tool has finished, then sends the tool's output later.

The tradeoff is a change to your control flow. The canonical agentic loop runs each requested tool, returns its output, and repeats while `stop_reason == "tool_use"`. Because an async tool's output is delivered after its `tool_result`, that loop has to be modified; the "Make tool calls async" guidance describes how. If you don't adopt async tools, the standard loop stays as it is.